The Claude Academy course "Tool use with the Messages API" presents its code in the Python SDK, and some lessons also show JSON. Being able to read both is enough, since learners write no code on the page and instead apply each fix to their own tools afterwards. Anyone who wants to try a technique themselves needs an API key from a Claude Console account. Trying computer use additionally takes a desktop in a container and code to drive it.